Codes from an authenticator app are not an accepted second factor under Specialized Access in Anthropic's Cyber Verification Program, and neither are SMS, voice, emailed codes, or push approvals. Sign-in by email magic link has to be turned off as well. What does count is a smartcard/PIV, a FIDO2/WebAuthn security key, or a passkey, which may be stored on the device or in a password manager. These methods, consistent with NIST SP 800-63B-4 and CISA's fact sheet "Implementing Phishing-Resistant MFA", are what the program calls phishing-resistant multi-factor authentication.